# Troubleshooting: dictation and sign-in messages in Claude Code for VS Code

**Symptom: voice dictation fails with a speech service error**

Claude Code in VS Code can report a failed dictation in any of three wordings:

- `Dictation error: The speech service refused the connection`
- `Dictation error: The connection to the speech service was lost`
- `Dictation error: Couldn't connect to the speech service`

All three share one diagnostic step. Open the VS Code Command Palette, run **Claude Code: Show Logs**, and search the logs for `Speech-to-text`.

**Symptom: dictation is reported as turned off**

The message `Voice dictation is turned off by your organization` looks related, but it calls for a different response. It names your organization instead of the speech service, so the next step is a question for a person. Ask your administrator whether voice dictation is available for your organization.

A quick way to tell the two cases apart is the opening of the message. Text that begins with `Dictation error:` and mentions the speech service sends you to the logs. Text that mentions your organization sends you to your administrator.

**Symptom: the sign-in screen says a request was refused**

If the Claude Code sign-in screen in VS Code shows `The last request was refused`, take two steps in order:

1. Select **Cancel** on the sign-in screen.
2. Read the error shown in the conversation, and look up that error in the Claude Code error reference, which lists runtime messages with the fix for each.

The text to search for in step 2 is the conversation's error, not the sign-in screen's sentence.